`/fact-check` is a slash command of the multi-agent research system in Anthropic's GitHub repository anthropics/claude-agent-sdk-demos. Its definition is the Markdown file `research-agent/.claude/commands/fact-check.md`. A user types the command followed by the statement to be examined, and the command's job is to fact-check that claim or verify the information in it:

```
/fact-check <claim>
```

The research agent's README lists it in the same table as `/research <topic>`, `/competitive-analysis <company>` and `/market-trends <industry>`.